**Is `StatusCode` all that Go gives me?**

*I assumed the named error types were a feature of the SDKs with exception classes, and that Go users of the Claude API are stuck comparing integers. True?*

No. The Claude API Go SDK exposes the API error type string through the method `.Type()`, which is an alternative to branching on the numeric `StatusCode`. Note the capital T and the parentheses, since Python, TypeScript, Ruby and PHP use a `.type` property instead. Unwrap the error first, because all non-2xx responses arrive as `*anthropic.Error`:

```go
var apierr *anthropic.Error
if errors.As(err, &apierr) {
    switch apierr.Type() {
    case "rate_limit_error":
        // rate limiting
    case "overloaded_error":
        // overload
    }
}
```

A transport-level failure makes `errors.As` return false, leaving no API error type to read.